**Does a merchant-facing assistant do anything for the people ordering on Grab?**

Anthropic's Grab case study argues that it does, indirectly, through what it calls a virtuous cycle. The Merchant AI Assistant, which runs on Claude, gives recommendations to Grab's merchant partners. When merchants act on them, for example by adding menu photos, launching targeted promotions, or optimizing their listings, consumers can find more engaging offers and more diverse options on the platform. Merchants that perform better then lead to satisfied customers, and the case study says this strengthens the Grab platform.